**Q: I've got a `prompt` hook on Stop in Claude Code that just says "Carry on if the build is broken." It's worded as an instruction, not a yes/no question. Has anything changed in how that kind of hook gets evaluated?**

Yes. Claude Code 2.1.294, released October 8, 2026, improved how `prompt` hooks on the Stop and SubagentStop events are judged when they are written as instructions. Your wording, "Carry on if the build is broken," is exactly the style the change addressed. The result was that Claude became less likely to stop early with such a hook in place. Read that as a lower likelihood, not a guarantee. The improvement covered both Stop and SubagentStop hooks. Run `claude --version` to see whether your installation is at 2.1.294 or later.